# Reference card: what depends on the Claude model on Bedrock `bedrock-runtime`

Several capabilities of Claude on Amazon Bedrock's `bedrock-runtime` endpoint vary from model to model. InvokeModel and Converse are the endpoint's two APIs, and every feature below except the context window is reached through InvokeModel.

| Capability | Model condition | What to send |
|---|---|---|
| Context window | 1M tokens for Claude 4.6 and later; 200k tokens for Claude Opus 4.5, Claude Opus 4.1, Claude Sonnet 4.5 and Claude Haiku 4.5 | Not applicable |
| Computer use toolset | Select models | A `tools` entry of type `computer_toolset_20260801` |
| Browser use toolset | The same select models | A `tools` entry of type `browser_toolset_20260801` |
| Mid-conversation system messages | Select models, excluding Claude Sonnet 5 | A `role: "system"` message in `messages` |
| Per-message effort (beta) | Models that support it on `bedrock-runtime` | The `mid-conversation-output-config-2026-07-01` beta |
| Compaction on demand (beta) | Supported models | The `compact-2026-09-04` beta |

**Toolsets.** One check covers both, because the two toolsets run on an identical set of models.

**System messages.** When the chosen model lacks the feature, as Claude Sonnet 5 does, the options are migrating to a supported model or using the top-level `system` field.

**Effort.** A system message changes effort mid-conversation by setting `output_config.effort`. If the beta is absent or the model is unsupported, the request can fail with the 400 error `messages.N.output_config: Extra inputs are not permitted`, in which `N` is that system message's index in `messages`.

**Compaction.** Asking for a summary yields a response with one `compaction` content block. Each later request containing that block needs `compact-2026-09-04` again. Call InvokeModel for this feature, not Converse.